**Four skills and a valuation component in one plugin**

Drafting a memo for a private equity investment committee, checking portfolio companies against plan, building return sensitivity tables and writing a spreadsheet file without a live Excel workbook are four separate jobs. Each has its own skill: `ic-memo`, `portfolio-monitoring`, `returns-analysis` and `xlsx-author`, in that order. A fifth piece, the `valuation-reviewer` component, covers quarter-end portfolio valuation review for a fund. All five are packaged together in Valuation Reviewer, a plugin listed in the Claude marketplace on claude.com.